**How long does Anthropic spend looking for Purview labels before it calls my Inference hooks endpoint, and what do I see if it gives up?**

Anthropic waits 1 second for labels. If the read runs out of time, the file frame's `sensitivity_labels` object arrives like this:

```json
{
  "type": "not_checked",
  "reason": "time_limit"
}
```

`not_checked` covers any case where Anthropic didn't read the Microsoft Purview labels or the read didn't finish. Besides `time_limit`, the reason can be `failed` (the read failed, Anthropic skipped it, or Anthropic couldn't rely on the answer), `not_supported` (the upload route doesn't read labels), or `null` when no other reason fits. This result differs from `found` with an empty list, which means Anthropic found no label. File frames belong to file checks, a beta part of Inference hooks for Claude Enterprise organizations.